**Q: We see both `user_profile_billing_not_authorized` and `user_profile_not_billable` in our Claude Messages API logs. Aren't those two names for the same failure?**

No. Both come with HTTP 403 on `POST /v1/messages` and both concern the request's user profile (the party the request is attributed to), but they say different things.

`user_profile_billing_not_authorized` is about authorization. Either the customer that the user profile represents has not authorized you, the caller, to bill them, or the authorization that your request's credential uses has ended. The response doesn't say which of those happened.

`user_profile_not_billable` is less specific. It states only that the request's user profile cannot be billed. The response offers no more precise error code and gives no reason.